While describing a change aloud to Claude Code in VS Code, Beatriz hides the Claude Code panel to read a file at full width. She pauses to think, and the recording ends far sooner than it did the day before.

Voice dictation in the Claude Code VS Code extension has shorter limits while the panel is hidden:

| Panel | No recognized words | Total time |
| :- | :- | :- |
| Visible | 60 seconds | 10 minutes after recording starts |
| Hidden | 15 seconds | Two minutes after hiding it |

The visible-panel limits assume a working connection and microphone. Beatriz should keep the panel visible while she dictates. If a visible-panel recording ends on the 60-second limit while she was speaking, she can move closer to the microphone, reduce background noise, and confirm that the dictation language matches what she speaks.